A C# program can ignore a developer's `ant auth login` profile even though no Claude API key was actually supplied. In the Anthropic C# SDK, any assignment to one `AnthropicClient` property switches off profile reading, and an assignment of null counts too. In the code below the profile is skipped whether or not `MY_API_KEY` has a value, because the property being assigned is `ApiKey`.

```csharp
AnthropicClient client = new() {
    ApiKey = Environment.GetEnvironmentVariable("MY_API_KEY")
};
```